**Q: Since we run Claude through Amazon Bedrock, I assume only AWS has anything to say about pricing and Anthropic's docs are no use there. Right?**

That assumption misses one resource. Anthropic has its own pricing details relevant to Claude on Amazon Bedrock, and they appear under the title "Cloud platform pricing" in the Claude Platform documentation.

For Claude on Bedrock's `bedrock-runtime` endpoint (the `InvokeModel` and `Converse` APIs), Anthropic lists three pricing references:

- Anthropic's "Cloud platform pricing" in the Claude Platform documentation.
- The Amazon Bedrock pricing page from AWS: https://aws.amazon.com/bedrock/pricing/
- The Bedrock pricing guide in AWS's documentation: https://docs.aws.amazon.com/bedrock/latest/userguide/bedrock-pricing.html

The first comes from Anthropic and the other two come from AWS.